Shoppers on a used car advice service hold long conversations: one lookup about a model's recalls, then ten follow-up questions. The developer budgeted for retrieved pages only once per conversation, and the real input token totals run higher than planned.

With the web search tool in the Claude Messages API, search results count as input tokens in two places. They count within a turn, while Claude continues searching, and they count again in later turns of the conversation.

The later turns include them because the app sends the assistant's content blocks back exactly as received, with each result's `encrypted_content`, and the API decrypts that field to restore the results in Claude's context. Trimming the field to save tokens won't work: a missing or modified `encrypted_content` makes the request fail with a 400 validation error. The budget should instead carry search results forward through every follow-up.